**Parent organization as the unit of Compliance API rate limiting**

The parent organization is what the Claude Compliance API counts requests against: each one gets 600 requests per minute. That single budget covers every `/v1/compliance/*` endpoint and every key under the parent, meaning Compliance Access Keys and the Admin API keys of all linked organizations. Going over it returns a 429 `rate_limit_error`. A standalone Claude Console organization has no parent, so the 600-request budget applies to that organization and is shared across its Admin API keys. For a higher limit, contact your Anthropic representative.